**`sub` values differ per OAuth app**

A `sub` value identifies a person to one OAuth app in the Claude Console, and a second app gives the same person another value. Running one app for a product and another for its connector can therefore create two accounts for a single person. For sign-up with Claude from a connector (beta), the product and connector share an app. When the product already supports signing in with Claude, that existing app is the one to use, even if Linked billing has a separate app.